**A colleague told me the sector-overview skill in anthropics/financial-services lays out both the bull and bear case for a sector. True?**

Your colleague is right. The investment implications step, fifth in the workflow of the sector-overview skill, includes the key debates in the sector, framed as bull versus bear arguments. The same step asks where the best risk/reward opportunities are, which thematic bets can be expressed through the sector, and which catalysts could change the sector narrative. One caveat comes from the README of Anthropic's repository: its agents draft analyst work product for review by a qualified professional and do not make investment recommendations, and nothing in the repository constitutes investment advice.